Nadia's consulting engagement ended and the client removed her from their GitHub repository. She had added that repository to a Claude project and now wonders whether her chats about the architecture disappeared along with her permissions.

They didn't. With Claude's GitHub integration, losing access to a repository affects the repository content but not the conversations. In any project where the repository was added, Nadia can no longer view its contents, and the repository preview is removed. Her conversation history stays, so the explanations Claude gave her in earlier chats are still there to read. A missing preview after a permissions change on GitHub is therefore expected behavior.